Spelling out what must survive produces better summaries from Claude Fable 5.1 than leaving the choice open, since the model responds well to an explicit list of things to keep. This matters when a long conversation is compacted, meaning reduced to a summary that later turns build on. On the Claude API, server-side compaction supplies such direction on its own. A developer who compacts on the client has to put it into the summarization instruction.